Fast mode and batch requests each have a migration step for Claude Opus 5.6, with different starting models. Check any Messages API request that asks for fast mode if you come from Claude Opus 5.5, 5, or 4.6. Limit each batch request to 128,000 output tokens if you come from Claude Opus 5.5, 5, 4.8, 4.7, 4.6, Claude Sonnet 5.5, or Claude Sonnet 5.